**SEP-2571 and SEP-2532 must be resolved**

SEP-2571 (Resource Submission for Agent Coordination) and SEP-2532 (Resource Streaming for Binary Content Delivery) are Model Context Protocol (MCP) proposals that extend Resources. Both were open at the time of writing of the MCP Filesystems Working Group's charter, which was last changed on 2026-10-27. One of the group's success criteria is that each proposal in this space be resolved, so each of the two should end up folded in, superseded, or explicitly scoped out.